Before a rebrand, a marketing coordinator at a logistics firm wants an inventory of everything stored for the office display screens, so old logos can be tracked down. The script her colleague writes only needs to look. In the granular scopes reference of the Zoom plugin for Claude (anthropics/knowledge-work-plugins), the OAuth scope, or permission string, for reading the Zoom Rooms Digital Signage library's contents is:

```
zoom_rooms:read:digital_signage_library_contents:admin
```

It is also listed with `:master` in place of `:admin`. The reference pairs it with three endpoints: List Digital Signage content items, Get Digital Signage content item, and Get Digital Signage content folder. The script can list all items, fetch any one of them and fetch a folder under this scope. Playlists are read under a different resource, `digital_signage_library_playlists`.